The first instinct of a museum ticketing engineer is to reuse his server's whole configuration when testing how the MCP gateway treats signed agent tokens. On self-hosted Claude Managed Agents, the tester, `cma-server check-gateway`, gets a small settings file of its own, such as `check-gateway.yaml`.

He copies only two sections from the server's settings into it, `mcp` and `agent_identity`. If the server sets `limits.mcp_call_timeout`, that value comes along too.

One line then needs editing. In the server's settings, `key_file` gives the path where the server reads the signing key, such as `/run/cma-server/agent-identity/signing-key.pem`. The copy must give the key's path on the machine that runs the command, for example `./agent-identity/signing-key.pem`. His team moved that directory into `compose` during Docker Compose setup, so he writes `./compose/agent-identity/signing-key.pem`.